A scheduled job or CI job that launches Claude Code under a developer's organization sign-in stops being able to start it when that sign-in runs out, after about a month at most. Other credentials on the computer don't rescue the start: Claude Code passes over the developer's own cloud provider account and any provider or key in managed settings naming the organization. Administrators using the Enterprise Admin Console should plan for both cases. Only Claude Code versions earlier than 2.1.336 can resume, after at most one refused start, without the organization's provider or gateway.